An approval matrix for an IP practice looks different for a solo lawyer than for a corporate legal department, so the setting has to be known before the matrix is built in Part 4 of the onboarding interview. To get that branch right, Part 0 poses the question once, letting the user pick in-house, midsize / large firm, solo / small firm (no hierarchy), government / legal aid / clinic, or "My practice doesn't fit any of these." This step belongs to `cold-start-interview`, the setup skill of the ip-legal plugin in Anthropic's claude-for-legal repository.